The files are copied and the Slack channel is connected. Now Jonah, this week's on-call developer, has to begin configuration, and he is nervous about turning on half-finished automation in the middle of a busy release week.

Setup for Anthropic's On-Call Kit (anthropics/oncall-kit) begins with one sentence, said in the incident channel:

```
@Claude run the oncall-setup skill
```

Typing the same thing in a Claude Code session opened in the repo also works. The oncall-setup skill is a markdown instruction file telling Claude how to carry out the setup.

Jonah controls the pace. Setup has five phases, and each one stops and waits for human sign-off before the next begins. Nothing activates until the final phase, so the earlier phases can proceed without anything going live in the channel.